**From a described process to a packaged skill file**

After you explain a workflow in a chat and ask for a skill, Claude writes the required instruction file, SKILL.md, and arranges whatever you uploaded. Operations you described that must happen consistently get generated code, and the whole result is bundled as a skill file. To keep the structure in line with best practices, Claude relies on another skill, visible among the steps it took and named skill-creator.